# Which key accepts a suggestion? A guide by Claude Code renderer

Claude Code has two renderers, fullscreen rendering and the classic renderer, and command suggestions behave differently in each. Run `/tui` with no argument to see which is active. "Mid-prompt" below means typing `/` and a few letters after a space, later in a message.

| Your situation | Fullscreen rendering | Outside fullscreen |
| :- | :- | :- |
| You type a mid-prompt `/` and letters | Matches open as a list with no row highlighted | The rest of the top match shows as ghost text at the cursor, with a count like `+2` if more match |
| You press `Tab` | The top match is inserted | A sole match is inserted; several matches open the list |
| You want another match | Arrow keys, then `Enter` | `Tab` to open the list, then arrow keys and `Enter` |

**If you want to send the prompt unchanged in fullscreen,** press `Enter`. Since the open list has no highlighted row, your text goes out as typed.

**If you prefer the mouse,** use fullscreen rendering. There, the `/` command list and the `@` file suggestion list highlight the row under the pointer and accept the row you click.

**If the command is a plugin skill,** you don't need to remember the plugin prefix. A skill named `myplugin:deploy-app` matches on its bare name too, so typing `/deploy` finds it. Accepting that match makes Claude Code write out the complete name:

```text
/myplugin:deploy-app
```